A cell in the tabular-review skill (corporate-legal plugin, Anthropic's claude-for-legal repository) has four fields:

```
{value, state, quote, location}
```

`value` is the typed answer, or null if `state` is not `answered`. `state` is `answered | not_present | unclear | needs_review`. `quote` is the verbatim supporting text, and `location` is where that quote lives in the document. The quote must be exact, with no paraphrase and no ellipsis inside a sentence. Any cut has to fall at sentence boundaries and be marked.